# Timeline of a rename: replacing an MCP tunnel under Terraform

This sequence follows an MCP tunnel, which gives Anthropic a path to MCP servers in a private network, as it is adopted and renamed through the `anthropic_beta_tunnel` resource of the Anthropic Terraform provider.

**Stage 1: adoption.** The existing tunnel is brought under Terraform by its tunnel ID:

```shell
terraform import anthropic_beta_tunnel.example_beta_tunnel '<tunnel_id>'
```

**Stage 2: the refused rename.** Someone edits `display_name`, the optional human-readable name of 1-255 characters. This argument cannot be updated in place, so the edit calls for destroying and re-creating the tunnel. Terraform refuses, because `deletion_protection` defaults to `true` and blocks both destruction and replacement.

**Stage 3: lifting the protection.** The change to `deletion_protection` must be applied first, with the name left as it was (the names shown are example values):

```terraform
resource "anthropic_beta_tunnel" "example_beta_tunnel" {
  display_name        = "Internal MCP servers"
  deletion_protection = false
}
```

**Stage 4: replacement.** With protection off, applying the new `display_name` replaces the tunnel, which archives the old one. The new tunnel has a different `id`, `domain` and token, and it has no certificates.

**Stage 5: after archiving.** The old hostname does not come back. A tunnel's `domain` is a read-only hostname assigned by Anthropic, globally unique and never reused, even once the tunnel that held it is archived.

Destroying a tunnel outright follows the same rule as replacing it: set `deletion_protection` to `false`, apply that change, and only then destroy.